**Returning a structured failure from a tool in the TypeScript tool runner**

A plain string does not always describe a tool failure well enough. With the beta tool runner in the Anthropic TypeScript SDK, a failing tool can hand the model content blocks that are marked `is_error: true`. To do that, the tool's `run` function throws a `ToolError`, imported from `@anthropic-ai/sdk/resources/beta/messages`, and the runner catches it and forwards the content. Browser and computer toolsets are more limited, because anything other than text blocks in their `ToolError` is not sent.

```ts
run: async (input) => {
  try {
    return await takeScreenshot(input.url);
  } catch (e) {
    throw new ToolError([{ type: 'text', text: `Failed: ${e.message}` }]);
  }
},
```